**Caching the mid-conversation system message itself**

A mid-conversation system message, a `role: "system"` entry inside `messages` on supported Claude models, joins the stable history once sent. Starting with the next turn, the `cache_control` breakpoint can move beyond it:

```json
[
  { "role": "user", "content": "Plan the trip." },
  { "role": "system", "content": "Quote prices in euros." },
  { "role": "assistant", "content": "Day one..." },
  { "role": "user", "content": [
    { "type": "text", "text": "Add a museum.", "cache_control": { "type": "ephemeral" } } ] }
]
```

It is then read from cache like any other turn. Automatic caching advances the breakpoint without manual work. Turn-scoped messages (beta, `clear_at: "next_user_message"`) are the exception, since a cleared one is never in a cache key.